Some context offered by a Model Context Protocol (MCP) server is under the control of the application rather than the user or the language model. In that case the client is the party that attaches the contextual data and manages it. The server primitive described this way in the 2026-07-28 MCP specification, and labeled application-controlled, is Resources.